The GitHub MCP server acts as the intermediary in the communication flow diagram of the Observability Agent, a Claude Agent SDK recipe in Anthropic's claude-cookbooks repository. It sits between the agent and the GitHub API. The server is the participant that fetches information from the API and receives what comes back, and the agent exchanges no messages with the API itself. With `MCP` standing for GitHub MCP and `API` for GitHub API, the two messages are:

```
MCP->>API: Fetch info
API-->>MCP: Return data
```